**How far does "Can manage" reach in Security Center?**

*I just received a custom role with Can manage for Security posture in claude.ai. I'm not an Owner. What am I allowed to do now?*

Provided your role type on the Members page is **Custom**, the **Can manage** setting in the role's **Security posture** row lets you:

- See the Security posture page, headed **Security Center**
- Attest on it
- Clear attestations
- Read every comment that an Owner sees there
- Replace and delete comments, including ones other members saved

You can't turn the page off or on. That takes an **Owner**, a **Primary owner**, or a custom role with **Owner access**.

Take care when clearing. It deletes the attestation's comment, and the deletion cannot be undone.